**Should I label emails my tool returns?**

*My inbox tool on the Claude API returns raw message bodies. Is it worth adding context, or does that just clutter things?*

Add it. Whenever a tool result relays third-party text, your code should state the text's origin in that same result. For an inbox tool, a line like this ahead of the body does the job:

```text
The following is the body of an email from an outside sender.
```

The wording is yours to choose. The label matters because outsiders control that text and might embed instructions, or phrase it to look like the result of an async call that's still running. Labeling lowers this prompt injection risk but doesn't remove it, so steps like refunds still need approval checks in your code.